Which `jwks` type belongs in the issuer registration for AWS STS tokens? The issuer URL unique to each AWS account serves a public JSON Web Key Set (JWKS) endpoint, and that decides the answer for Claude Workload Identity Federation (WIF):

```json
{
  "name": "aws-sts",
  "issuer_url": "https://<uuid>.tokens.sts.global.api.aws",
  "jwks": { "type": "discovery" }
}
```

The type is `discovery`. These federation issuer values apply both in the Claude Console wizard and in the Admin API.